**Hypothetical findings and the `RiskAssessment` option**

Some findings in a clinical note are hypothetical, neither current nor historical, and an export to FHIR has to decide what to do with them. One choice is to leave them out; the other is to represent them with a `RiskAssessment` resource. These options exist because, according to clinical-note-extract, FHIR offers no native field for `temporality: hypothetical`. That skill, which extracts structured data from clinical notes, is published in Anthropic's anthropics/healthcare GitHub repository.